`AnthropicOkHttpClient.fromEnv()` in the Anthropic Java SDK finds credentials without being handed a key. It resolves them from the environment, where any of three things will serve: the `ANTHROPIC_API_KEY` variable, the `ANTHROPIC_AUTH_TOKEN` variable, or a profile created by running `ant auth login` with the Anthropic CLI. For local development, this method is the preferred choice over an API key hardcoded in the program.

```java
var client = AnthropicOkHttpClient.fromEnv();
```